**"Give AI the context and goals it needs"**

"Give AI the context and goals it needs" is a section of AI Fluency for Scientists (beta) on Claude Academy. Its premise is that AIs tend to give generic answers unless they have context about the user's work. The section shows what an AI needs to know to be helpful and how to make that context persist between sessions. Learners end up with an AI that already knows their research, methods and goals, plus five experiments to try with it.